**Does switching models break the tool link?**

A car-rental company's assistant fetches fleet data from a remote tool server. The developer wants to try `claude-haiku-5-5` for quick lookups and `claude-opus-5-6` for longer planning, and may later add an agent version. The worry is that one combination will lack support for remote tools.

The feature involved is Claude's MCP connector, which connects Claude to remote Model Context Protocol servers. It is available for all models through both the Messages API and Managed Agents on three platforms: the Claude API, Claude Platform on AWS, and Claude Models on Google Cloud (Anthropic managed). Both candidate models are therefore covered on any of the three.

The status is beta on every model, so no model choice avoids that label. With the Messages API, each request passes `mcp_servers`, a matching `mcp_toolset` in `tools` and a required beta header. With Managed Agents, the servers are declared on the agent.